An analyst at an online wine shop holds a role built from a managed policy with the `List*` wildcard. She can read the organization's audit log on Claude Platform on AWS, yet the queue of messages flagged by automated safety monitoring stays closed to her. Both routes start with `/v1/compliance`, so the developer expected one grant to cover them.

IAM treats the two features differently. `ListComplianceActivities`, which reads the Compliance API's Activity Feed, comes with managed policies that carry `List*`. The Safety Cases actions, whose names begin with `Reveal` or `RespondTo`, appear in only one managed policy, `AnthropicFullAccess`. `Get*` and `List*` do not match them in an `Allow` statement, and they do not match them in a `Deny` statement either.

The developer can name the needed action, such as `RevealAccountComplianceReviewCases`, with `Resource: "*"`, provided the analyst is trusted with all of the organization's Safety Cases and flagged messages.